**Q: Federal answer and motion to dismiss: what windows does the legal-clinic plugin's Illinois bands file show?**

Both share one window. The federal table in `legal-clinic/references/plausibility-bands/IL.md`, from Anthropic's Claude for Law School Clinics plugin, gives a typical range for a federal civil answer under FRCP 12(a) of about 21 days after service, or 60 or 90 days if service is waived. Its note says to confirm by service method. A motion to dismiss or other Rule 12 motion under FRCP 12(b) is listed as "Same as answer window" and is filed in lieu of the answer. These ranges are plausibility windows rather than holdings, so a student recomputes the deadline against the cited rule.